Personal Finance in Claude is a feature that Anthropic announced on November 5, 2026. It lets people connect bank and card accounts and ask Claude about their money. In the announcement, Anthropic said the feature would start rolling out in beta that same week, on the Pro, Max, and Ultra plans in the US.